The five steps of "Add the forward proxy's CA to the images" are the whole job when you refresh Claude Enterprise MCP tunnel stack images that were built for a forward proxy. Repeat only those steps, and don't drop the pinning of the digests, which is part of them. (CA stands for certificate authority.) The refresh is due before each upgrade, before the forward proxy's CA changes, and again after it changes. Around a CA change, apply the change once the digests are pinned.